A private IP address entry in `mcp.allowed_hostnames` is the alternative to a private hostname in self-hosted Claude Managed Agents. Use it when the Model Context Protocol (MCP) server is in an address range other than `10.0.0.0/8`, `172.16.0.0/12`, and `192.168.0.0/16`, or when you don't control its DNS records. Add the address to that list in the settings file, apply the change, and use the address in the agent's MCP server URL. The MCP server's certificate must include the address.